**We'd like to run our Access Transparency log checker in a throwaway container with no storage. Each run starts clean. Any problem with that?**

Yes, you would be discarding one of your two trust anchors. Responses about the Access Transparency transparency log (beta) are untrusted until they verify against two things you hold: the origin string you derive from your organization UUID, and the checkpoint you saved on the previous run. A checkpoint is the log's signed commitment to its entries through a tree size and root hash.

Only the very first run should get its checkpoint from the checkpoint endpoint. Each run after that asks for a consistency proof starting at the saved tree size, which is how you prove the log only grew. Give the job persistent storage and save the verified checkpoint at the end of every run.